Having used the `ant` CLI for months, a developer at a meal-kit subscription business has a habit: reach for `--max-items` whenever output must stay short. Now she wants a quick terminal peek at a handful of people in the company's Anthropic organization and wonders which flag stops the list.

For this Admin API command (the Admin API manages the organization itself), `--limit` does the job:

```
ant beta:organization:users list --limit 10
```

It returns at most 10 members. On the CLI's Admin API lists of members, invites, workspaces, workspace members and API keys, `--limit` caps the results. Her habit comes from most other `ant` list commands, where `--limit` sets the page size and `--max-items` is the cap. The reverse risk matters too: a script that passes `--limit 10` here expecting the full roster gets only ten.